On Claude Platform on AWS, one Claude Code skill used to fall back to the SDK or curl. Claude Code 2.1.304 (October 19, 2026) replaced that fallback, so that the skill works through the `ant` CLI on that platform instead. The skill that received this update is the one invoked as `/claude-api`.